A TypeScript codebase that doesn't use Zod can still define type-safe tools for Claude by describing their input in plain JSON Schema. The schema, with its `type`, `properties`, and `required` keys, goes in `inputSchema`, next to the tool's `name`, `description`, and `run` function.

```typescript
import { betaTool } from "@anthropic-ai/sdk/helpers/beta/json-schema";

const calculateSumTool = betaTool({
  name: "calculate_sum",
  description: "Add two numbers together",
  inputSchema: {
    type: "object",
    properties: { a: { type: "number" }, b: { type: "number" } },
    required: ["a", "b"]
  },
  run: async (input) => String(input.a + input.b)
});
```

This helper for the Anthropic TypeScript SDK's beta tool runner is `betaTool()`.